The openshell-policy demo in anthropics/claude-quickstarts shows one control: the NVIDIA OpenShell sandbox in which a Claude Managed Agents session's tools run. It does not demonstrate tool permissions or spending limits. The demo agent leaves `bash` on the toolset's default, `always_allow`, and its sessions have no budget. For your own agents, the quickstart's README says to set both as the security guide describes.